Three machines run the same Go tool at a small map publisher, where Claude checks place-name spellings. One has an API key exported in its shell, another has an auth token variable, and the third belongs to an editor who signed in from the command line. The maintainer is about to write branching code for all three.

The Anthropic Go SDK client already covers these cases, including for Claude Managed Agents programs. Created with no options, it resolves credentials from the environment:

```go
client := anthropic.NewClient()
```

It can draw on any of three sources:

- the `ANTHROPIC_API_KEY` environment variable,
- the `ANTHROPIC_AUTH_TOKEN` environment variable,
- a profile created by running `ant auth login` with the Anthropic CLI.

Provided the first two machines use those exact variable names, that single line serves all three. It is also the preferred form for local development, and it keeps a key from being hardcoded.